Basic science can score well either through generality or through the amount learned, and two examples show the contrast. High generality with medium learning describes the ribosome stalling complex, which benefits from translation being a universal, fundamental process. Medium generality with high learning describes the Oxytricha germ-line nucleus: other organisms may not share its genomic acrobatics, yet its elegant mapping scores highly on what was learned, with genome-editing tools as a possible bonus. Both ratings come from the bio-research plugin's Optimization Function Selection skill in anthropics/knowledge-work-plugins.